Ninety transit agency websites sit in the configuration of a commuter alerts service, several written with a trailing section such as `example.com/alerts`. The developer used domain filtering on the Messages API server tools and now pastes the entries into an agent's toolset. The request comes back with a 400 `invalid_request_error`.

Claude Managed Agents (beta, header `managed-agents-2026-04-01`) uses the same field names, `allowed_domains` and `blocked_domains`, on its `web_search` and `web_fetch` entries. Two of its limits differ from the Messages API and explain the rejection. Each list is capped at 64 domains, and a domain listed for `web_fetch` cannot include a path.

For `web_fetch`, she shortens `example.com/alerts` to `example.com`. To get under the cap, she can merge related hosts, since a listed domain also covers all its subdomains. A `web_search` domain may carry a path suffix, though plain hostnames are preferred there too.